On Monday a connected calendar tool in Claude behaved differently than it did on Friday. Diego, the workspace administrator at a small publisher, has been messaging colleagues one by one to ask whether anybody edited it.

The Compliance API activity feed lets him check directly. An `mcp_server_updated` activity (the `McpServerUpdated` object) records that an MCP server's configuration was updated. He filters for that type:

```
GET /v1/compliance/activities?activity_types[]=mcp_server_updated
```

Each result carries an `actor`, the server's `mcp_server_id` and `mcp_server_name`, and an optional `created_at`. Other events have their own types: `mcp_server_created` when a server is added to the organization, `mcp_server_deleted` when one is removed, and `mcp_server_managed_auth_updated` when enterprise managed authorization (auto-connect) settings are set, changed or cleared. The `activity_types[]` filter cannot be combined with `exclude_activity_types[]`.